Before a planning meeting, an architect at a ticketing marketplace fills in a one-page summary for a concierge agent that remembers fans' favorite venues. Three cells are empty: where the remembering part runs, how mature it is, and what data stays stored.

The feature is memory stores in Claude Managed Agents, collections of text documents that persist across sessions. It is in beta on all four platforms that offer it: the Claude API, Amazon Bedrock, Claude Platform on AWS, and Claude Models on Google Cloud (Anthropic managed).

For the third cell, memory stores are not eligible for zero data retention (ZDR). The one exception is self-hosted Managed Agents under Legacy ZDR. Sessions are stateful resources, and their transcripts persist until the developer deletes them.

One footnote applies: on Claude Platform on AWS and on Claude Models on Google Cloud (Anthropic managed), sessions on self-hosted environments can't use memory stores.